**Decision Guide: Running Claude Code in Parallel with Git Worktrees**

**Do you have several different tasks waiting?**
If so, parallel instances are worth considering. Starting extra copies of Claude Code is easy because Claude is lightweight, and each copy takes its own task. Different parts of the project advance simultaneously instead of sequentially, much as they would with a team of software engineers. A single task gives additional instances nothing separate to work on.

**Is the project managed by Git?**
If it is, worktrees are available right away. A Git worktree extends Git's branching functionality: it creates a complete copy of the project in a separate directory on your machine. That makes it a good match for parallel work, where every Claude Code instance needs a workspace to itself.

**Will the tasks touch the same files?**
Edits made in separate worktrees stay apart while the instances work. Overlapping changes can surface as merge conflicts when the worktree branches come back into the main branch. Claude Code can resolve those conflicts automatically, based on its understanding of what changed in each branch, so the merge can be delegated along with the development.

**How many instances should you run?**
The approach scales to as many as you can manage. One workable setup has four VS Code windows open at once, each with a Claude Code instance in its own worktree:

1. One updates document tests.
2. One adds logging.
3. One adds note-taking tools.
4. One adds a subtract tool.

Choose the count by how many concurrent tasks you can keep track of.